# `disableAutoUpdates` and the relaunch offer in Claude Desktop

`disableAutoUpdates`, a Claude Desktop managed configuration key, had its behavior changed in v3.6556.1 (2026-10-22). When a newer version is installed while Claude is open, the app began offering to relaunch into that version. The offer covers three platforms: macOS, Linux, and on Windows the MSIX package.